**Which Security posture statuses count as failures in the Compliance API, and can I split them into automatic and manual?**

Two statuses have the rating `failed`. `review` occurs only on automatic controls and means the current value is looser than the recommended value. `failed` occurs on both kinds: either the current value does not meet the recommendation, or an attestation omitted from the response produces that result.

The response has no field for the kind of control. For status `failed`, use `current_value`, where `null` marks a manual control:

```python
# control is one entry of the response's "controls" array
if control["status"] == "failed":
    kind = "manual" if control["current_value"] is None else "automatic"
elif control["status"] == "review":
    kind = "automatic"
```